A quality lead at a translation agency has built a setup that pulls fields from client order forms, and he wants to test it on real examples before relying on it. He needs a way to keep a collection of test cases, add to it and remove ones that no longer apply.

The Extend plugin for Claude, which turns documents into structured data, includes three evaluation tools. `create_evaluation_set` creates an evaluation set, `add_evaluation_items` adds items, and `delete_evaluation_item` removes an item. They sit alongside the marketplace listing's statement that users can build and test reusable extractors, classifiers and workflows on real documents before running them at scale in their Extend workspace.